**My Python loop prints `block.text` for everything in `response.content`. I just enabled summarized thinking. What has to change?**

The loop needs to branch on block type, because the summary and the answer live in different fields. A Claude Messages API response can hold thinking blocks, whose summary is in `block.thinking`, and text blocks, whose answer is in `block.text`. A `match` statement handles both with the Python SDK:

```python
response = client.messages.create(
    model="claude-opus-5-6",
    max_tokens=16000,
    thinking={"type": "adaptive", "display": "summarized"},
    messages=[{"role": "user", "content": prompt}],
)

for block in response.content:
    match block.type:
        case "thinking":
            print(f"Thinking: {block.thinking}\n")
        case "text":
            print(f"Answer: {block.text}")
```

Checking `block.type` also frees you from relying on position. Thinking blocks come ahead of the answer, so the first block isn't always the text you want.